For the lowest latency from a Model Context Protocol (MCP) server in a Claude Code plugin, the plugin-dev comparison points to stdio (standard input/output). WebSocket comes next with a rating of low, and both SSE (Server-Sent Events) and HTTP are rated medium. On setup effort, the easy rating goes to stdio and HTTP, while SSE and WebSocket are each rated medium.